**Am I right that slack-gif-creator needs just three Python packages?**

Yes, the dependencies section of Anthropic's slack-gif-creator skill lists three: pillow, imageio and numpy. One command installs all of them:

```bash
pip install pillow imageio numpy
```

The skill, which lives in the anthropics/skills GitHub repository and helps create animated GIFs optimized for Slack, draws its frames with PIL's `Image` and `ImageDraw`. Its example code also imports modules such as `core.gif_builder`, `core.validators`, `core.easing` and `core.frame_composer`, which are the skill's own utilities and do not appear in the pip command.